At a hackathon, forty people share one venue network, and many are asking Claude Code to look up library docs. Kenji's lookup fails even though he has fetched only two pages all morning. The tool result starts with `The safety check for domain example.com is rate-limited`.

The message comes from WebFetch, the Claude Code tool for retrieving pages, which first checks each hostname against Anthropic's domain safety blocklist at `api.anthropic.com`. Here the check endpoint replied with HTTP `429` because too many domain checks came from the same network. The limit is shared, so Kenji's light usage doesn't protect him, and it can remain exhausted for minutes.

The message instructs Claude not to loop on WebFetch or sleep to wait it out. It says to continue without the page, report the rate limit, try at most once later, and stop if that attempt is rate-limited too.